**I turned off `type`, `key` and `hold_key` in my computer toolset, so the keyboard is locked out now. Correct?**

That isn't enough. In the Anthropic TypeScript SDK's beta computer toolset (`computer_toolset_20260801`, subclassed from `BetaAbstractComputerToolset20260801`), click, scroll and drag calls can carry a `text` field. It still reaches your driver when those three keyboard tools are disabled, and it can press any key.

Handle this in `confirm`, the callback asked before each call runs. Have it ask about pointer calls that carry `text`, in addition to the keyboard tools. This line detects them, where `ctx` is the `BetaComputerConfirmContext` passed to the callback:

```ts
const pressesKeys = 'text' in ctx.input && !!ctx.input.text;
```

Keep supplying `confirm` even with the keyboard tools off, because without one no call is asked about at all.